**The Deepgram `connection` object in the Zoom RTMS example**

`connection`, the live transcription object returned by `deepgram.listen.live` in the Zoom plugin's RTMS Deepgram example, is used in three places. Its `send(buffer)` method runs inside the `@zoom/rtms` client's `onAudioData` callback. Its `"Results"` event handler reads text from `data.channel.alternatives[0].transcript`. Its `finish()` method runs in `onLeave`.

```javascript
connection.on("Results", (data) => {
  const transcript = data.channel.alternatives[0].transcript;
  if (transcript) {
    console.log(`[Deepgram]: ${transcript}`);
  }
});
client.onAudioData((buffer, timestamp, metadata) => {
  connection.send(buffer);
});
client.onLeave(() => {
  connection.finish();
});
```